Getting local work counted toward a project depends on versions and on choosing a project. Claude Code in a terminal or on desktop needs its project set, along with Claude Code 2.1.305 or later or Claude Desktop 3.6556.1 or later. Cowork tasks on a computer need Claude Desktop 3.6556.1 or later and one project picked for the task. These rules belong to project tags, the beta cost-code feature on Claude Enterprise plans, which also reports in-project chat, the unified chat and Cowork experience in a project, and, with limits, the new version of projects (beta).